A product manager reviewing an internal knowledge assistant asks the engineer why short overviews appear twice in the pipeline. Wouldn't it be enough to use them for search and leave them out of the prompt, or to send them in place of the full passages?

The design comes from Level 2 of the Claude Cookbook RAG (retrieval augmented generation) guide, published July 2, 2024. There, Claude writes a 2-3 sentence summary of each chunk, and the summary is used in two phases. In the embedding phase it is combined with the heading and original text. In the retrieval phase it is included in the context given to the LLM.

The aim is a more comprehensive and focused context: for each relevant chunk, the LLM has a concise overview (the summary) and the detailed information (the full text). The guide says this could lead to more accurate and relevant answers, without guaranteeing it.